**More visibility into a self-hosted runner**

Yuki operates her company's self-hosted runner for Claude Code. Her monitoring amounts to a script that searches logs, and she usually learns of a broken hook only when a developer complains.

Claude Code 2.1.341 (December 9, 2026) added several operational tools to the self-hosted runner:

- the option `--health-host 127.0.0.1`
- a `/readyz` page on the orchestrator
- metrics for refused model requests
- metrics for how sessions are released
- startup warnings for hooks that can't run
- startup warnings for host config that can't be read

With 2.1.341 or later, Yuki can check `/readyz` on the orchestrator, watch the two new groups of metrics, and read the startup warnings to catch unusable hooks or unreadable host config when the runner starts.